Publishing an artifact on Claude.ai creates a shareable URL that can be sent to other people. An artifact is something Claude builds in the conversation, such as an interactive showcase of repurposed marketing content. The link is useful for brainstorming and sharing ideas with teammates and other stakeholders. Recipients do not need Claude accounts to view a published artifact.